# Test plan: failure paths of a Linked billing token refresh

These cases check a Python `refresh_connection()` modeled on Anthropic's sample for Linked billing (Claude Platform OAuth, beta). The function marks a customer's stored tokens `on_hold` before it posts the refresh token to `auth.claude.com`. Each test fakes the answer, then counts the requests and inspects the hold.

The classifier under test decides whether a `5xx` might follow a refresh that worked. Its helper `error_body()` returns the JSON object in the response, or `{}` when there is none.

```python
def is_lost(response: httpx2.Response) -> bool:
    if response.status_code < 500:
        return False
    refused = (
        response.status_code == 503
        and error_body(response).get("type") == "error"
        and "retry-after" in response.headers
    )
    return not refused
```

| First attempt | Requests | Hold afterward | Result |
| --- | --- | --- | --- |
| `httpx2.ConnectError` or `httpx2.ConnectTimeout` | 1 | Removed | Same exception re-raised |
| `429` or another `4xx` that isn't `invalid_grant` | 1 | Removed | `httpx2.HTTPStatusError` |
| `503` with top-level `"type": "error"` and `retry-after` | 1 | Removed | `httpx2.HTTPStatusError` |
| `"error": "invalid_grant"` | 1 | Kept, `hold_reason="invalid_grant"` | `RefreshOnHoldError` |
| `503` without `retry-after`, after 1 second; resend gets `200` | 2 | Cleared by the new tokens | Token returned |
| `502` after 6 seconds | 1 | Kept | `RefreshOnHoldError` |
| Another `httpx2.TransportError` after 1 second; resend gets `429` | 2 | Kept | `RefreshOnHoldError` |

The last three rows exercise `SECOND_REQUEST_DEADLINE_SECONDS = 4`. A lost refresh is resent once, and only if at most 4 seconds of `time.monotonic()` have passed. The resend has no tolerance: a transport error or any status other than `200` leaves the connection on hold.

Add an assertion that the function never waits and resends after a `429` or a `503` refusal. That step belongs to the caller.